**What's the equivalent of `setTimeout` and `setInterval` in a Claude Code mod?**

The mods API, which each hook receives as `$`, has a `$.clock` namespace for this. `$.clock.after` takes the place of `setTimeout`, and `$.clock.every` takes the place of `setInterval`. Watch the argument order: the delay in milliseconds comes first and the function second.

```javascript
const once = $.clock.after(5000, fn)    // calls fn once, five seconds from now
const timer = $.clock.every(60_000, fn) // calls fn every minute
timer.cancel()
const now = await $.clock.now()         // the time in milliseconds
```

Both calls return a timer with a `cancel()` method for stopping it. For the current time, use `await $.clock.now()`.